Reviewing an agent platform, Pieter asks a pointed question: if an agent goes looking in its own shell, can it use the network rules to reach someone else's session?

For the `openshell-policy` quickstart in Anthropic's claude-quickstarts repository, which runs Claude Managed Agents sessions in NVIDIA OpenShell sandboxes, the answer has two parts. The agent can read its own session token, and its shell can use the six routes in the base policy, the grants every sandbox gets from `policy/base.yaml`.

Four of the six routes are pinned to the agent's own session. The other two are the work item routes, and they are pinned only to the environment. On those two, the sandbox policy does not separate sessions; the API's check of the token is what keeps the agent away from another session. Pieter records that separation as depending on the API for those routes.